**Computer use and browser use tools under `inline-tools-2026-09-15`**

The computer use tool and the browser use tool are exceptions to inline definition on the Claude API. The `inline-tools-2026-09-15` beta lets a `tool_addition` block carry a full `tool_definition`, but during the beta these two tools can't be defined that way. Declare them in `tools` up front, then add them by reference with a system-role message, as in this Python shape:

```python
{"role": "system", "content": [
    {"type": "tool_addition",
     "tool": {"type": "tool_reference", "name": "<declared tool name>"}},
]}
```

A `tool_reference` names a tool that `tools[]` already contains.